The map in the code-modernization plugin's live progress pane draws one tile for each module. Tiles are sized by lines of code and grouped by business area, or by directory if no map has been made yet. Colour shows how far a module has come, and a legend beneath the map names the colours in use. When Claude or one of its agents reads a module, its tile lights up blue for a few seconds; a write lights it yellow. A fan-out of agents can therefore be watched as it moves across the system.